Five market-size estimates of $14.9bn, $18.3bn, $21.1bn, $21.2bn and $22.1bn reduce to a consensus of $15-22bn. The lowest and highest figures set the bounds, every estimate counts toward the range, and each end is rounded to the nearest $1bn. This full min-max approach is called the size consensus in the "Calculation Verification Reference" (`calculation-standards.md`), which Anthropic publishes in anthropics/financial-services as part of the pitch-deck skill in the Pitch Agent plugin.